Technicians troubleshooting factory machinery chat with a Claude API assistant for an entire shift. Once in a while, one ordinary question takes far longer than its neighbors, always when the conversation has grown large.

The app uses compaction, which replaces older turns with a summary that the model writes on the server. Producing that summary is a generation like any other, and it takes time. When compaction is triggered by a token threshold, the request that crosses the threshold writes the summary first, so that technician's question waits for it.

What can be changed is which turn does the waiting. Where an on-demand form of compaction is offered, the app sends a separate request in the background while the context still has room. That request returns the summary, and no turn is held up. Compaction alters what the model sees in either form, so recall needs checking on an eval.